**Q: Code review question: a PR sends `max_tokens=4000` with `budget_tokens` of 8000 to Claude Haiku 4.5. Is that pairing valid?**

No, the numbers are the wrong way round. Extended thinking, the Messages API setting that gives Claude a token budget for reasoning, requires `budget_tokens` to be at least 1,024 and less than `max_tokens`, so the answer has room. This Python version satisfies both rules:

```python
client = anthropic.Anthropic()

response = client.messages.create(
    model="claude-haiku-4-5",
    max_tokens=12000,
    thinking={"type": "enabled", "budget_tokens": 8000},
    messages=[{"role": "user", "content": "Is 1,007 a prime number?"}],
)
```

Add one more comment to the review: `thinking.type: "enabled"` with `budget_tokens` is deprecated. Claude 4.7 and later models do not support it and reject such a request with a 400 error. Adaptive thinking is the recommended alternative.